A data pipeline debugging agent runs long investigations on Claude Sonnet 5 at `xhigh` effort. One report comes back as pages of reasoning and half a sentence of conclusion, along with this value:

```text
stop_reason: "max_tokens"
```

The budget ran out. `max_tokens` is a hard limit on total output, covering thinking as well as response text, and on long tasks adaptive thinking can consume a large share of it. A tight limit can yield a response that is almost entirely thinking followed by a truncated answer.

Whenever Claude Sonnet 5 runs at `high`, `xhigh` or `max` effort, `max_tokens` needs headroom for thinking and tool calls. Effort is the parameter that trades intelligence against token spend. Either of two changes resolves the truncation: raise `max_tokens`, or drop effort to `medium`. Since `xhigh` is recommended for the hardest agentic work, raising the limit preserves that setting.